A full workspace ARN on Claude Platform on AWS identifies one workspace, and it can be listed under `aws:SourceArn` in the KMS key policy for a customer-managed encryption key (CMEK). Its form is:

```text
arn:aws:aws-external-anthropic:<REGION>:<AWS_ACCOUNT_ID>:workspace/<WORKSPACE_ID>
```

The last placeholder, `<WORKSPACE_ID>`, takes the workspace ID, which starts with `wrkspc_`. The compartment ID is a different value and doesn't go there.